A new product manager at a recipe-sharing app is told he now owns "checking posts before they go live", and he wants to know what that job covers.

Anthropic's cookbook "Content policy enforcement with Claude" calls this content moderation. It defines the term as checking content against a written policy before it goes out, then deciding what happens to it. Three outcomes are possible: publish it, reject it, or send it to a human reviewer.

Two inputs meet in that process. The policy is a plain-English document from a policy, legal or brand team. The content can come from anywhere, including user comments, seller listings, advertiser creatives and marketing campaigns that legal has to clear. The cookbook notes that this content arrives continuously, often at volumes that no human team can keep up with.